**Q: In one place my Java code must pause until an async Claude stream is over, and in another it should just log how the stream ended. Is there one mechanism for both?**

Yes. In the Anthropic Java SDK, chain `onCompleteFuture()` after `subscribe()` to get a future that represents the end of the stream. To wait until the stream is done, call `.join()` on it. To react to the outcome, attach `.whenComplete(...)`: `error` is null on success and non-null on failure.

```java
// Wait for the end
client.async().messages().createStreaming(params)
    .subscribe(chunk -> IO.println(chunk))
    .onCompleteFuture()
    .join();

// React to the outcome
client.async().messages().createStreaming(params)
    .subscribe(chunk -> IO.println(chunk))
    .onCompleteFuture()
    .whenComplete((unused, error) -> {
        if (error != null) {
            IO.println("Something went wrong!");
        } else {
            IO.println("No more chunks!");
        }
    });
```

Both calls take `params`, a `MessageCreateParams`.